# Questions and answers: locating files and repositories in Claude Code 2.1.336

Claude Code 2.1.336 (December 3, 2026) changed how several lists present files, artifacts and repositories, both in Claude Code on the web and in the VS Code extension.

**An older file is not visible in Outputs on the web. How is it found?**
Outputs, which lists a session's files and published artifacts, gained a button named Show earlier files. It looks for older files in long cloud and Remote Control sessions.

**In what order did Outputs list things after the release?**
Published artifacts came first, and files appeared below them.

**Where did the second repository menu for a scheduled task's GitHub trigger go?**
It was replaced. In Claude Code on the web, editing a scheduled task's GitHub trigger could show an extra menu below the repository menu. Version 2.1.336 instead made the repository menu list the task's own repositories first.

**How does someone open a file that Grep or Glob found in VS Code?**
Grep searches file contents and Glob matches file paths, and each call appears as a row in the chat. In the extension's new look, the newer of its two interface designs, the release made found files open as links beneath the row.

**Did the numbers on those rows change?**
The labelling improved. Counts on Grep and Glob rows in the new look began saying what they count.